**Same agent settings, new client, earlier conversation**

Picking up a saved conversation in a fresh client, even in a new process, should not require rewriting the agent's configuration. With the Claude Agent SDK in Python, duplicate the existing `ClaudeAgentOptions`, add the stored session ID as `resume`, and open a new `ClaudeSDKClient` on the duplicate; its next query carries on from the transcript on local disk. The standard-library helper that makes the duplicate is `replace` from `dataclasses`.

```python
from dataclasses import replace
from claude_agent_sdk import ClaudeSDKClient

async def resume_chat(expense_options, session_id, msg):
    resume_opts = replace(expense_options, resume=session_id)
    async with ClaudeSDKClient(options=resume_opts) as client:
        await client.query(msg)
        events = [m async for m in client.receive_response()]
    return events[-1].result
```